**Q: Login spike vs. login drop in Common Room's signals guide: what does each mean?**

Both appear among the product (1st-party) signals in the interpretation guide that comes with the Common Room plugin's account-research skill, and each one calls for contact with the account. When login frequency spikes, the guide takes it as increased engagement and recommends following up to understand why it happened. When login frequency drops, the reading is a risk of disengagement or churn, and the guide says proactive outreach is needed. The purpose differs in the two cases: after a spike you are trying to learn the cause, and after a drop you are responding to the chance that the customer is pulling away.